**Q: I passed a plain dict definition to `add_tools()` hoping the runner would still execute my Python function of that name. It answered "not found". Why?**

Raw definitions in `runner.add_tools()` (Anthropic Python SDK tool runner, `inline-tools-2026-09-15` beta) are meant for server tools, which the API runs:

```py
runner.add_tools({"type": "web_search_20250305", "name": "web_search"})
```

The runner never executes a raw definition. A call to one receives a "not found" error result along with a warning, and the runner immediately stops running any function tool that shares the name. To have the runner execute your code, pass the function tool itself. Also note that an `mcp_toolset` definition needs its server listed in `mcp_servers`, and `add_tools()` leaves that param untouched.